# Preventive Checks Versus Symptom Diagnosis in the Zoom Android Runbook

The Meeting SDK Android runbook in the partner-built Zoom plugin for Claude gives two kinds of guidance. Some entries are things to confirm up front, and others start from a failure already observed.

| | Preventive checks | Fast decision tree |
|---|---|---|
| Starting point | The app's setup and design | A visible symptom |
| Form | Items to confirm | Symptom mapped to likely causes |
| Examples | Integration surface, event and state handling | 401 errors, a failed join |

**Preventive side.** The opening check asks whether the app is a Meeting SDK embed path for Android, as opposed to one that only uses the REST `join_url`. If a wrapper platform is involved (Web, React Native or Electron), extra runtime and bridge checks are required. A later check covers events and state. It asks the developer to tie meeting or session state changes to participant identity and role, to handle reconnect and waiting-room transitions explicitly, and to keep callback, promise and event handlers idempotent, that is, safe to run more than once, so that actions are not duplicated.

**Diagnostic side.** When 401 or signature errors appear, the runbook directs attention to the backend signature claims, time skew, or mismatched app credentials. When the interface loads but the app cannot join, the likely causes it names are a wrong role, ZAK or password field, or invalid meeting data. A ZAK is the credential the runbook lists for host start flows when needed.